`agent.md` is the file that defines the Field monitor quickstart for Claude Managed Agents, and it has two parts. The YAML frontmatter, between the `---` lines, carries six configuration keys: `name`, `description`, `model`, `mcp_servers`, `tools` and `metadata`. Everything below the frontmatter is Markdown and serves as the agent's instructions. An abridged view with some keys left out:

```markdown
---
name: Field monitor
description: Scans software blogs for a topic and writes a weekly what-changed brief.
model:
  id: claude-opus-5-6
  effort: low
---

You track a fast-moving technical field.
```